For an account brief that starts from where the seller left off and only then adds public signals, rather than the other way around, the Claude Cowork prompt should mention both kinds of input. Salesforce supplies the internal side, while the 10-K annual filing and exec LinkedIn posts supply the public side. This practice is called combining internal and public sources.